Can Claude still reach `status.example.com` once the rule naming that host is gone? The answer depends on what is left. Another entry may allow or block the host, a credential may match the request, and the environment (Claude's sandbox) has its own network access setting. Those remaining entries, credentials, and environment determine reachability after a domain entry is deleted from a Bundle through the Claude Tag API, a beta restricted to Claude Enterprise organizations.